**Briefing: Help Center, Chat and Talk Tools in Zendesk MCP Bridge**

*Subject.* Zendesk MCP Bridge is a plugin for Claude whose description centers on Zendesk tickets. Its tool list extends further, to help center content, chats and Talk. This briefing covers those eleven tools and the condition for using the plugin.

*Help center.* Seven tools carry the prefix `C_helpcenter_`. Four of them have names for listing or showing content: `C_helpcenter_listArticles`, `C_helpcenter_listCategories`, `C_helpcenter_listSections` and `C_helpcenter_showArticle`. The other three have names for creating or updating content: `C_helpcenter_createArticle`, `C_helpcenter_updateArticle` and `C_helpcenter_updateTranslation`. Articles account for four of the seven names, while categories, sections and translations account for one each.

*Chats.* Two tools are named for chats, and both sit under the prefix `C_zendesk-public-api_`. They are `C_zendesk-public-api_get_chat` and `C_zendesk-public-api_list_chats`.

*Talk.* The same prefix covers a pair of Talk tools, `C_zendesk-public-api_get_talk_account_overview` and `C_zendesk-public-api_get_talk_current_queue_activity`. One is named for an account overview and the other for current queue activity.

*Prerequisite.* Anyone who wants to use Zendesk MCP Bridge must enroll in the Zendesk Bridge Open EAP. The enrollment is found in Zendesk Admin Center > AI > External AI. This condition is stated for the plugin as a whole, so it covers the help center, chat and Talk tools just as it covers the ticket tools.